A freelance developer built an agent on Claude Sonnet 5.5 under his own API account. He wants to hand a saved conversation to his client so that she can continue it from her company's separate account, with Claude's earlier reasoning intact.

The reasoning won't carry over. It is stored in thinking blocks, the encrypted records that API users send back with each exchange. On Claude Mythos 5.2, Claude Fable 5.2, Claude Sonnet 5.5, and Claude Haiku 5.5, only the account that created a thinking block, or an account linked to it, can read that block. Automatic linking covers accounts in the same Claude Platform parent organization, AWS organization, or Google Cloud organization.

From her unlinked account, the request still continues without an error, but the API drops the thinking. To keep the reasoning, the conversation has to continue under the creating account or a linked one.